A line chart of daily Claude spend at a travel-booking company zigzags: Thursday appears before Monday, and Saturday lands at the end. The developer split the results by day and expected the dates to arrive in sequence.

Splitting alone doesn't order by date. In the beta Usage and Cost Analytics API, rows are ranked by size unless told otherwise. A time series needs two settings together: `time_bucket_width`, which cuts the range into UTC buckets, and `order_by=time`. Rows then arrive one bucket after another, starting with the newest. For a chart that reads left to right, `order=asc` puts the oldest bucket first. Inside any one bucket, the largest rows lead.

The query string for `GET /v1/organizations/analytics/cost` would include:

```text
time_bucket_width=1d&order_by=time&order=asc&group_by[]=model
```